Lucía supervises junior accountants and wants all of them to complete the same piece of training this quarter. A new hire starts next week and must be included, and last quarter's task is still cluttering the list.

The DataCamp plugin for Claude lists four tools for group assignments:

```
create_group_assignment
add_member_to_group_assignment
archive_group_assignment
delete_group_assignment
```

Her quarter's training matches `create_group_assignment`, and the late arrival matches `add_member_to_group_assignment`. For the old task, the plugin offers archiving and deleting as two separate tools, `archive_group_assignment` and `delete_group_assignment`. Managing assignments belongs to the plugin's team admin features, so Lucía needs to authenticate before she can use them. The catalog search that works without sign-in does not include this.